An additional 9% off cost and roughly 2 percentage points more accuracy: that is what Anthropic measured after cleaning up six customer support prompts that had been migrated from Opus 4.8 to Opus 5.5. Each prompt contained one planted anti-pattern, such as "verify twice" or a manual scratchpad. Once those were gone, the extra tool calls and duplicated reasoning went with them, which explains the lower bill. The cleanup was done by a command from the claude-api skill in Claude Code:

```
/claude-api prompt-audit
```